**Closing an event stream while keeping the query**

A browser app may need to close a query's event stream for a while and open it again without ending the query. The Claude Agent SDK for TypeScript has supported this since version 0.3.304, in its browser SDK (`@anthropic-ai/claude-agent-sdk/browser`). Closing is done with `suspendSseStream(query)`, and reopening is done with `resumeSseStream(query)`.